**Q: I've got Zoom's prebuilt video UI running, and now I'd like my app to react when things happen, like someone getting into the call or the layout switching. What can I listen for?**

The Zoom Video SDK UI Toolkit offers named listeners for its own events. `onSessionJoined()` fires when the session is joined successfully, `onSessionClosed()` when the session has ended, `onSessionDestroyed()` when the UI Toolkit is destroyed, and `onViewTypeChange()` when the view mode has changed. For events of the underlying Video SDK, `on()` subscribes and `off()` unsubscribes. The ui-toolkit skill of the Zoom plugin in Anthropic's knowledge-work-plugins repository lists these and shows two of them in use:

```javascript
uitoolkit.onSessionJoined(() => console.log("Joined"));
uitoolkit.onSessionClosed(() => uitoolkit.destroy());
```